**File IDs in the new projects experience**

A file ID in claude.ai's new projects experience (projects that Claude coordinates as one ongoing conversation) lasts only until the file is saved again. Each save assigns a new ID, and the Compliance API for Claude Enterprise then answers requests for the previous ID with 404. The file itself may still be present. Calling List project attachments again returns its current ID.